**Q: Sessions in our agent start on Claude Fable 5.2 and sometimes hand off to Claude Sonnet 5.5. I was about to write logic that strips `block_binding` at the handoff. Necessary?**

Probably not. `thinking.block_binding`, the beta object that sets how mismatched thinking blocks are treated under preserved thinking, can stay in your requests across a model switch on two conditions. You keep sending `anthropic-beta: thinking-binding-controls-2026-08-01`, and every model in the route accepts the object with the `thinking` type you send it.

For your pair, `adaptive` is the type to use on both sides. Watch the per-model settings: Claude Sonnet 5.5's `"between_tools"` type rejects `block_binding`, `enabled` is a 400 on Claude Fable 5.2, and `"disabled"` with the object is a 400 everywhere. If a leg uses one of those, change its type or leave the object off.